**Claude Haiku 5.5 thinking rules in brief**

Claude Haiku 5.5 offers a single thinking mode in the Claude API, adaptive thinking, and that mode is active by default. A request does not need to switch it on. The fixed-budget style used by older models is unavailable: including `budget_tokens`, the parameter that sets a token count for thinking, causes a 400. A TypeScript field like the following must not be sent to Claude Haiku 5.5:

```typescript
thinking: { type: "enabled", budget_tokens: 4096 }, // 400 on Claude Haiku 5.5
```